Routing Claude requests over more than one AWS region while staying inside a single geography is the job of an Amazon Bedrock inference profile. Claude in Amazon Bedrock (`bedrock-mantle`) has four of them: US, EU, JP, and AU. A team working from Osaka (`ap-northeast-3`) or Tokyo (`ap-northeast-1`) would use JP, since both regions list it. For Melbourne (`ap-southeast-4`) or Sydney (`ap-southeast-2`), the matching profile is AU.